# Worked example: checking file and artifact downloads in Python

A Claude Enterprise team verifies what it retrieves from claude.ai chats through the Compliance API. Files and artifacts come back in different shapes, so each needs its own check.

**A file.** The file content endpoint streams binary data with `Transfer-Encoding: chunked` always set. The name arrives as `Content-Disposition: attachment; filename*=utf-8''<percent-encoded filename>`, the RFC 5987 extended form used for every name, and `Content-Type` gives the MIME type recorded for the stored content. For verification, `Content-MD5` holds the MD5 of the served bytes in base64, per RFC 1864:

```python
import base64, hashlib

def matches_header(body: bytes, content_md5: str) -> bool:
    return base64.b64encode(hashlib.md5(body).digest()).decode() == content_md5
```

A match confirms the transfer but says nothing about the user's original upload. The file's `size_bytes` and `md5` fields likewise refer to stored content. Its name, `mime_type` and `Content-Type` may still point to the original format, so the team inspects the bytes to learn the real one.

**An artifact.** An artifact is a versioned document that keeps one `id` and gains a new `version_id` with each revision. The artifact content endpoint takes the `version_id` and replies with JSON: `content` is exactly that version's text, accompanied by `title` and `artifact_type`. Get artifact metadata calculates `size_bytes` and `md5` from the UTF-8 encoding of the text, so the team parses the JSON first:

```python
import json

artifact = json.loads(response_body)
data = artifact["content"].encode("utf-8")
size, digest = len(data), hashlib.md5(data)
```

These values are the ones to compare with the metadata. Measuring `response_body` would include the JSON around the text.